**Q: I learn best by copying something complete. Does anyone have a full example of a custom tool written the way Anthropic's agent-sdk-workshop expects?**

A: Here is the workshop's Python example for the Agent SDK, a tool named `send_slack_message`:

```python
@tool(
    "send_slack_message",
    "Send a message to a Slack channel. Use for notifications and alerts. "
    "Returns confirmation, does not wait for replies.",
    {"channel": str, "message": str},
)
async def send_slack_message(args: dict) -> dict:
    channel = args.get("channel", "")
    message = args.get("message", "")

    # For the workshop: mock it. In production: call the Slack API here.
    return _text_result(
        f"[MOCK] Would have posted to #{channel}:\n{message}"
    )
```

The `@tool` decorator carries the name, the description that guides the model, and the input schema in Python types. The async function receives one dict, reads each input with `args.get`, and returns through `_text_result`, the workshop's helper for building the required text result. This version is a mock and posts nothing to Slack. It belongs in `02-breakouts/_shared/tool_library.py` and still has to be registered with a category's server and in `TOOL_CATALOG`.